While Claude Code works on a refactor in an isolated copy of her repository, Lucía wants a reminder of which branch and folder she left behind, so she can find her way back.

During a worktree session, the JSON that Claude Code sends to a status line script (the script whose output appears in the bar at the bottom) includes a `worktree` object. `worktree.name` is the active worktree, `worktree.path` is its absolute path, and `worktree.branch` is its git branch, for example `"worktree-my-feature"`. `worktree.original_cwd` is the directory Claude was in before entering the worktree, and `worktree.original_branch` is the branch checked out before entering. Hook-based worktrees have neither `worktree.branch` nor `worktree.original_branch`.

```python
import json, sys
wt = json.load(sys.stdin).get("worktree")
if wt:
    print(wt["name"], wt.get("branch", "-"), wt["path"])
    print("from", wt["original_cwd"], wt.get("original_branch", "-"))
```